**Q: Our internal booking API has four endpoints. I assume my MCP server should expose four tools to Claude, one each?**

No. Design the Model Context Protocol (MCP) server around the tasks people ask Claude to do: one tool per task, with each tool calling every endpoint its task needs.

Take a meeting-room API with `GET /rooms`, `GET /bookings?day=`, `POST /bookings` and `DELETE /bookings/{id}`. Staff ask things like "Find a room for six people at 10 a.m." With a tool per endpoint, Claude would need two tool calls for that request. Grouped by task, two tools are enough. `find_available_rooms` uses both `GET` endpoints, and `book_room` uses `POST /bookings`. The `DELETE` endpoint gets no tool, because neither finding nor booking a room needs it.